The frozen input set of a minimal Claude API cost eval holds about 20-30 real requests, taken from production logs or written by hand. Freezing means that the set does not change between runs: every configuration receives identical inputs. This size is sufficient for keep-or-revert decisions on a single tradeoff lever, such as effort or model. Moving production to the final configuration requires the larger bar of roughly 50 cases.